**Q: We run several companies in QuickBooks Online. I assume Meridian Connector for QuickBooks has one permission level for everything, so granting write access to one company opens up all of them. Is that right?**

No, access is set company by company. Meridian Connector for QuickBooks, a plugin on the Claude marketplace, can connect multiple QuickBooks Online companies to the same agent, and you choose read-only or read-write access separately for each one. You could, for example, let Claude write to one company while it only reads from another. The plugin's listing calls the multi-company setup "great for booking intercompany JEs", where JEs are journal entries and intercompany ones record dealings between companies.